A final result in the Python Agent SDK often arrives with several fields set to `None`. The reason is that one flattened dataclass, `ResultMessage`, represents every kind of outcome, and it leaves empty whatever is irrelevant to the outcome at hand. The possible outcomes are `"success"` and four error variants: `"error_during_execution"`, `"error_max_turns"`, `"error_max_budget_usd"` and `"error_max_structured_output_retries"`. The field that names the outcome, and so tells you which other fields hold values, is `subtype`.

```python
def report(message):  # message is a ResultMessage
    if message.subtype == "success":
        print(message.result)
    else:
        print(message.subtype, message.errors)
```